**Watching and pausing a long workflow**

Arjun kicked off a workflow in Claude Code to audit his company's internal libraries, and a meeting is about to start. He'd like to see how far it has come, hold it while he is away, and keep it for next quarter if it turns out well.

The `/workflows` command opens the workflow progress view, which handles all of that:

```
/workflows
```

From this view he can watch, pause, resume or save workflows, and it covers both running and completed ones. Arjun pauses the audit before the meeting, opens `/workflows` again afterward to resume it, and returns once it has completed to save it.